**Enterprise admin here. We never touched the Claude Motion setting, so it switches on for us on January 6, correct?**

Yes, provided your organization is eligible. Anthropic's Claude changelog states that on Enterprise plans, Claude Motion turns on by default on January 6 for eligible organizations that haven't chosen a setting. Both conditions apply: the organization must be eligible, and it must not have picked a setting already. The default as described covers only organizations with no choice recorded, and the changelog states it for Enterprise plans specifically. Claude Motion is the feature that turns charts, text, shapes, and images into animations that Claude writes as editable code.